Sometimes the last few turns of a conversation have to reach Claude verbatim even though the history is being summarized. Both beta kinds of compaction on the Claude API allow this. With the token threshold kind, the method is pausing after compaction and putting those turns back in. With the on-demand kind, the summary is limited to older turns, an option called compaction that keeps recent turns.